# A pairing session: who holds the token?

Two engineers are updating a script that calls Claude's Messages API with the MCP connector, the feature that reaches remote Model Context Protocol (MCP) servers directly.

**Priya:** The wiki server uses OAuth. Does the connector renew the token for us?

**Tomás:** Not on the Messages API. We obtain the access token, we refresh it, and we pass it as `authorization_token`. Every request also carries `mcp_servers` plus a matching `mcp_toolset` in `tools`.

**Priya:** Our old request, from the deprecated `mcp-client-2025-04-04` version, never had a `tool_configuration`. All the wiki tools were simply on. Do we need a toolset at all?

**Tomás:** Yes, but the smallest kind. The migration pattern for that case is an MCPToolset, meaning the `mcp_toolset` object, with no `default_config` and no `configs`.

```json
{
  "mcp_servers": [
    {"type": "url", "url": "https://wiki.example.com/sse", "name": "wiki",
     "authorization_token": "YOUR_TOKEN"}
  ],
  "tools": [{"type": "mcp_toolset", "mcp_server_name": "wiki"}]
}
```

**Priya:** And if this script becomes an agent in Claude Managed Agents?

**Tomás:** The setup changes. We would declare the wiki server on the agent, and each session would supply credentials by referencing a vault. The agent definition itself would contain no secrets.

**Priya:** We run on Claude Platform on AWS. Is that route open to us?

**Tomás:** It is. There, as on the Claude API and Claude Models on Google Cloud (Anthropic managed), the connector is offered through both the Messages API and Managed Agents for all models. Either way it is beta, as it is on every model.